**Why an agent's output shows initialization and internal state**

System initialization details and internal state appear in a Claude Agent SDK agent's output when the script prints every message without checking its type. Someone debugging an agent can make use of that raw view, while in ordinary runs it is noise. What is being displayed is the unfiltered stream from `query`, as produced by this Python loop body:

```python
print(message)
```